A public library's reading-recommendation agent executes tools on the library's own hardware. The developer assumed the files on that machine were the master copy of what the agent remembered, so he drafted a script to snapshot them and keep a history.

Those files are only a working copy. With Claude Managed Agents in a self-hosted environment, the memory store on Anthropic's side remains the source of truth, and the SDK worker (`EnvironmentWorker` in Python, TypeScript or Go) downloads and syncs it. Memory versions, redaction, and viewing or editing in the Console all work as they do for cloud sessions. A librarian can correct a wrong note in the Console, and the worker writes that remote change to disk when it next reconciles.

To follow what the agent reads or writes in memory, watch the session's event stream, where these operations appear as ordinary tool events.